**Q: Claude Code screen reader mode: minimum version? And how do I switch it on?**

You need Claude Code version 2.1.181 or later. From that version on, screen reader mode (plain, sequential text with labels and cues) can be enabled in three ways, and they differ in how long the choice lasts:

- A command-line flag covers one session: run `claude --ax-screen-reader`.
- An environment variable covers every session in a terminal: set `CLAUDE_AX_SCREEN_READER=1`.
- A settings file entry makes it permanent: add `"axScreenReader": true` to `~/.claude/settings.json`.

Whichever method you pick, the first line of the session announces that the mode is on.